**Q: I figured the MCP Inspector CLI only sends headers that a Server Card declares and ignores the rest. Right? And can I override one the card hard-codes?**

Undeclared headers aren't ignored. When you connect with `--server-card <url>`, a `--header` that the card doesn't declare is still sent to the server.

Overriding works too. A Server Card, the JSON document describing a remote MCP server's URL and headers, can fix a header's value and put template variables inside it, which you'd normally fill with `--card-var <key>=<value>`. Passing a `--header` with the same name replaces the fixed header, and the CLI then doesn't ask for that header's template variables. Don't assume the same leniency for `--card-var`: one that the card's remote doesn't declare fails the run with exit `1`.